The page claude.ai/move-claude-science serves people who used the old Claude Science desktop app, the standalone program that has closed. There they can add a copy of their app work to Claude or get answers about moving. On Team and Enterprise plans, an admin may need to allow this first.